Before a large refactor, it helps to see how Claude intends to go about the job rather than have it begin right away. The Claude desktop app's Code tab offers this through one of its permission modes, the settings that govern what Claude does without approval. With it selected, Claude first puts forward a proposed approach and the work comes after. Claude Code Desktop calls this mode Plan.